Customers of an online travel company keep reporting scams that borrow its name. Lucía, who handles brand protection, deals with each report as it arrives and feels a step behind. She wants to notice trouble earlier and to go after whatever the scammers have built.

Digital Risk Protection is the part of Doppel aimed at this work. Doppel is a social engineering defense platform powered by Claude, and its Claude Marketplace listing describes three abilities for this defense. Customers can see attacks forming. They can map attacker infrastructure, meaning the resources that attackers operate, across channels. They can then dismantle that infrastructure where it originates. As Doppel presents it, the first ability speaks to Lucía's wish for earlier notice, while mapping and dismantling speak to her goal of removing what the scammers depend on.